**Built and proposed: Claude Cowork projects at Airtree compared**

Staff at Airtree, a venture capital firm, make their own tools with Claude Cowork, the product that lets Claude complete knowledge-work tasks autonomously. Partner Jackie Vullinghs told Anthropic about projects that already existed and about ideas for an internal hackathon the firm had planned, where the team pitches Cowork workflows to build. The table keeps the two groups apart.

| Project | Status at the interview | Purpose |
|---|---|---|
| Interactive quiz app | Built by the Head of Marketing and Comms | It prepares a spokesperson for interviews, drawing key messages, insights and data points from a dense media briefing document. |
| Personal CRM | Built by Vullinghs with Claude Code | It is connected to Cowork through a custom MCP so that teammates can query it. |
| Portfolio snapshot portal | Hackathon idea | It would give anyone in the firm an instant read on a company's performance and key updates. |
| Travel briefing tool | Hackathon idea | It would automatically compile what to know about the meetings and events in an itinerary. |
| Automated fund analysis reporting | Hackathon idea | It would capture movements across periods, explain what drove changes, and produce summary reports for quarterly and half-yearly reviews. |

The two finished projects work differently. The quiz reshapes a single document so that the spokesperson thinks through responses rather than passively reading a brief. The CRM adds another system for Cowork to reach, in line with a finding that Vullinghs reported for Airtree: "Claude Cowork's value scales with the number of systems you connect it to."

On the firm's overall progress with Cowork, Vullinghs said Airtree was "just scratching the surface."